The setup-env component belongs to the Qlane plugin in the Claude marketplace, and its job is to set up Qlane testing for a repository. As the listing describes it, setup-env finds the repository's Qlane project or creates one, and it creates a test target or fixes an existing one. It then has the developer enter the target's variables and test credentials on a Qlane page.